**In our codebase `agent=` is sometimes a string and sometimes a dict when we start Claude Managed Agents sessions. Which is right, and which one lets me change settings?**

Both are valid. The session create request in Claude Managed Agents (beta) accepts `agent` in three forms, shown here as Python values:

```python
by_id = agent.id
pinned = {"type": "agent", "id": agent.id, "version": 1}
adjusted = {"type": "agent_with_overrides", "id": agent.id, "system": None}
```

The plain ID string starts the session on the agent's latest version. The `type: "agent"` object pins it to the version you name. The third form, `type: "agent_with_overrides"`, is the one for changing settings: it alters parts of the agent's configuration for that single session, in this case by clearing the system prompt. Check the `type` key in your dicts to see which kind each call uses.